The immediate-actions checklist in the memo template of subpoena-triage, a skill in Anthropic's claude-for-legal litigation-legal plugin, has six items. It records whether a legal hold has been issued, whether outside counsel is engaged, when meet-and-confer is scheduled, whether a matter was created in the log, an insurance or cost-shifting analysis if burden is large, and who receives internal escalation. Creating a matter is usually a yes for anything above the smallest third-party documents subpoena. If no hold exists, the checklist says to run this with subpoena scope:

```
/legal-hold [slug] --issue
```